The **Test users** list of a Linked billing app (Claude Platform OAuth, beta) has two rules. It holds up to 10 people. Each address must match the address of the person's Claude account exactly, although letter case doesn't matter. For example, `name+test@example.com` is a different address from `name@example.com`.